**Q: I'm fairly new to this. My script that registers an identity provider with Anthropic got a 403 back, and a teammate asked me whether it was the "sandbox egress" error. Where in the response would I even see that?**

Look in the response body, at the nested field `error.details.error_code`. For the Claude API's beta Create Federation Issuer endpoint (`POST /v1/organizations/federation_issuers`), which registers an OIDC issuer for workload identity federation, that field holds the endpoint-specific code. If its value is `sandbox_egress_restricted`, you have the error your teammate means. That code is paired with HTTP status 403. Read the body instead of relying on the status line alone, because this endpoint, like every method, can also return the general HTTP errors.